Claude Fable 5 is worth choosing over cheaper, less intelligent models under a simple rule that Cursor engineer Nate Schmidt gave in Anthropic's July 2026 customer story. "If you have a good sense of what the path from A to B looks like, you might not need Fable. If you're at A and you have no idea where B is, Fable is an excellent choice," he said. He added: "When I want to build something the right way, Fable is the first model I think of."